**Sending a file to an earlier conversation from a script**

A project coordinator on Windows keeps her meeting notes in `notes.md`. She wants a batch script to add them to the Claude Code conversation she already started and print the answer, so that she can stop opening the interface and pasting by hand.

Claude Code's non-interactive mode fits. Adding `-p` returns a reply without the interactive interface, and the prompt can be an argument or arrive on stdin, as in `claude -p "your question"` or `echo "your question" | claude -p`. The flag also works with `--continue` and `--resume <session-id>`, so her script can use:

```text
type notes.md | claude -p --continue
```

The `-p` is essential here. Without it, `claude` tries to start an interactive session with piped stdin, and on Windows that ends with `Claude Code can't read the keyboard here` and exit code 1.